Autofix Bot, a code review plugin made by DeepSource Corp, combines 5,000+ static analyzers, according to its Claude marketplace listing. Static analyzers are tools that inspect code without running it. The listing says the plugin uses them to scan both a user's own code and that code's dependencies for CVEs, the publicly catalogued Common Vulnerabilities and Exposures.